**Exercise: a blocked link the day before launch**

*Situation.* A team serves end customers with Claude on Amazon Bedrock. Its user profiles, which identify those customers on each request, are created in Organization A on the Claude API. A second AWS account is due to take traffic tomorrow, but the Verification Portal refuses to link it to Organization A. An engineer learns that a different team once linked this account to Organization B. Evaluate three proposals.

1. Unlink the account from Organization B in the portal, then link it to A.
2. Send Organization A's profile IDs from the new account anyway, and treat successful responses as a sign that it works.
3. Keep ID-carrying traffic on the first, linked account and contact the Anthropic account team.

*Discussion.* The earlier link explains the refusal: the portal turns away any account or project that another organization already holds.

Proposal 1 is not possible. You can't unlink an account yourself, and the portal offers no way to move a link between organizations. The account team does that, just as it handles requests for more links than the portal allows.

Proposal 2 breaks one of two rules that hold on Amazon Bedrock and on Claude Models on Google Cloud (Google managed). The IDs satisfy the first rule, since the team created those profiles. The second rule says to send them only from accounts and projects you linked, and the team has not linked this account to Organization A. Successful responses would settle nothing, because on these platforms they don't confirm that an ID matches one of your profiles.

Proposal 3 respects both rules. The new account starts sending IDs after the account team has moved its link to Organization A.